**I figured adding the text editor tool to my Claude request was the whole job. A coworker says there's an implementation order. What is it?**

Your coworker is right, because the tool is client-side and your application performs the file work. Declaring it in the Messages API (type `text_editor_20250728` for Claude 4 and later models) lets Claude request operations. The implementation has four steps:

1. Write helper functions for file operations such as reading, writing and modifying files, and consider backup functionality here.
2. Handle tool calls by command type: `view`, `str_replace`, `create`, `insert`.
3. Add security measures: path validation, backups, graceful error handling and permissions checks.
4. Process Claude's responses, extracting each `tool_use` block and returning a `tool_result`.

The helpers come first.